**Design note: background work in the Claude Cookbook's instant compaction class**

*Goal.* The Claude Cookbook recipe "Session memory compaction", published January 16, 2026, describes instant compaction. The session memory, a summary of the conversation with Claude, is generated ahead of need once a soft token threshold is reached. It is not left until the context is full. The Python class `InstantCompactingChatSession`, built on the Anthropic Python SDK, has to do this without holding up the chat.

*Execution.* Memory updates run on a `threading.Thread`, so the chat continues while a summary is being written. The threads are daemon threads, which means that background work does not prevent the program from exiting.

*Shared state.* The background thread writes a session memory that the chat also uses. A `threading.Lock` keeps that state thread-safe, so the shared memory can be updated safely.

*Bookkeeping.* Two fields record how far summarizing has progressed. `last_summarized_index` holds the index of the last message included in the session memory. `tokens_at_last_update` holds the token count at the last memory update, and the class uses it to see whether enough new tokens have been added to trigger another one.

The constructor initializes these fields as follows:

```python
import threading

self.session_memory = None
self.last_summarized_index = 0
self.tokens_at_last_update = 0

self._update_thread: threading.Thread | None = None
self.last_update_time = None
self._lock = threading.Lock()
```

A new session therefore begins with no memory, no running thread and both progress fields at zero. The recipe requires Python 3.11 or higher and lists familiarity with Python threading as helpful but not required.